Handling `pause_turn` with the Anthropic Python SDK takes a check and a second call. After a Claude API request that uses the web search server tool, compare `response.stop_reason` with `"pause_turn"`. On a match, call `client.messages.create` again with the same tools, adding the paused content as an assistant message after the user message.

```python
client = anthropic.Anthropic()
user_msg = {
    "role": "user",
    "content": "Search for comprehensive information about quantum computing breakthroughs in 2025",
}
tools = [{"type": "web_search_20250305", "name": "web_search", "max_uses": 10}]

response = client.messages.create(
    model="claude-opus-5-6",
    max_tokens=4096,
    messages=[user_msg],
    tools=tools,
)

if response.stop_reason == "pause_turn":
    continuation = client.messages.create(
        model="claude-opus-5-6",
        max_tokens=4096,
        messages=[user_msg, {"role": "assistant", "content": response.content}],
        tools=tools,
    )
```